In the Claude for Manufacturing plugin, the customer-inquiry-intake skill names two drawing facts that always land in the missing register, its list of things an RFQ never stated. One is a drawing or part with no revision given: a quote must say which revision it is priced to, and without one nobody can yet. The other is a change the customer describes as pending, such as "engineering may change the port thread," which is a risk to the revision being quoted and is sourced to the customer's own words. Each becomes a question to the customer in Step 5.